**Who answers for a digest that Claude posted?**

Suppose a weekly digest lands in a shared channel, produced by a Claude scheduled task (a saved prompt run on a schedule), and a reader questions its contents. A person at the organization has to be able to explain what it says, stand behind it and correct it. The same expectation applies to a skill that a department champion has published. Claude changes the way the work gets produced, but the accountability for that output remains with the organization's own people.